A language-learning app uses two Claude models. Conversation practice runs on `claude-sonnet-4-6`, while flashcard generation still uses a model from before Claude 4.6. After a developer edited the shared request helper so that every call asks to run in the US, conversation practice kept working and every flashcard call began failing with a 400 error.

The cause is model support. The helper now adds `inference_geo`, the Messages API parameter that chooses where inference runs. It is supported on Claude 4.6 and later models, and a request that sends it to an earlier model returns a 400 error.

There are two fixes. The helper can leave `inference_geo` out for the older model, which stops the error but drops the per-request US choice. Or flashcards can move to a supported model such as `claude-sonnet-4-6`, `claude-opus-4-6` or `claude-haiku-5-5`, where `inference_geo: "us"` is accepted.